Repeating the same lookups for every person on a team, first expenses and then budgets, is a loop over similar entities. Code handles that repetition, and it can also apply logic that shrinks the results so less material passes through the model's context. Either situation, repeated calls across like items or computation that trims the data, points to having Claude write the code and call the tools from the code execution environment. The Claude API name for this is Programmatic Tool Calling (PTC).